# How to restore Claude Code plugins that have gone missing

A plugin install has two parts that can be lost separately: the record in `installed_plugins.json`, and the plugin's install directory. These steps cover both.

## 1. Check the list

```shell
claude plugin list
```

If the output includes `installed_plugins.json could not be read and was rebuilt`, the old file wasn't valid JSON or wasn't a list of plugins, so it couldn't say what you had installed.

## 2. Read the kept file

The note gives the path of a file named `installed_plugins.unreadable.<date>.<hash>.kept`. Open it to see what the old file recorded and compare that with the current list. Claude Code never reads this file back, so nothing is restored from it automatically. It also ages out on the `cleanupPeriodDays` schedule. The note keeps appearing for as long as the `.kept` file sits beside `installed_plugins.json`.

## 3. Reinstall what is missing

Install again each plugin that the old file recorded and that you are now missing.

## 4. Handle the reverse case: record present, files gone

When the **Errors** tab of `/plugin` shows `Plugin "<name>" not cached at <path>` and no repository's `.claude/settings.json` enables the plugin, run this in your shell:

```shell
claude plugin install <name>@<marketplace>
```

An existing record doesn't get in the way, because the command re-downloads a plugin whose install directory is missing. A plugin that a repository's settings enable takes `--scope project` and is installed from the project folder.

## 5. Reload

Type `/reload-plugins` in the Claude Code session. The "not cached" entry disappears from **Errors**, and the plugin shows under **Installed**.